Skills from a GitHub repository is the Claude Managed Agents option for loading an agent's skills out of a codebase instead of uploading them. It gives developers a second route alongside upload. The skills live in the repository, in the `.claude/skills` directory at its root, and Managed Agents discovers them there when a session, which is a run of the agent, starts.